**`claude --debug` as a check on an organization-only mods policy**

Running `claude --debug` on a test machine produces a debug log that shows whether Claude Code enforces a policy allowing only the organization's mods (plugins that run code inside Claude Code).

```bash
claude --debug
```

The organization's mod, listed in `prependPlugins`, has `tier prepend` on its `hooks module` line. A mod that the user installed gets this line:

```text
refused by cc-plugin-sec-default: mods are limited to your organization's by policy (allowManagedModsOnly)
```

An earlier line in the log still reports that the user mod's hooks module `loaded`, so the refusal is what confirms the policy.